**Why does my Claude Haiku 4.5 coding agent so rarely ask the advisor for help?**

*I paired Haiku 4.5 with a stronger model through the advisor tool. It's fine on research jobs, but on coding jobs it just plows ahead. Bug?*

That is known behavior. The advisor tool (beta on the Claude API) lets a cheaper executor model consult a more capable advisor model mid-generation, and its built-in description nudges the executor on when to call. Claude Haiku 4.5 reads that default guidance conservatively. For research and lookup work, the resulting low call rate is appropriate. For coding, the same restraint costs quality, since an early consult there reliably pays for itself. Anthropic offers an alternative system prompt block for Haiku executors doing mostly coding or write tasks to address this gap.